A long answer can be correct and still be mis-scored if the grader quietly cuts off part of its input. If the grader crashes instead, the event should be logged as an infrastructure failure and not counted as a model failure. An eval therefore needs a grader that gets through the longest output a model could generate without truncation, timeout or crash. The eval-audit-and-sweep skill from Anthropic's "Picking the Right Model" workshop covers this in its audit checklist, `audit.md`, as the check "Handles large outputs."